Nobody at a small ski-rental booking service wants to run a storage bucket, yet the developer of its Claude-powered reservation assistant would like to hold the encryption key and decide whether Anthropic staff review flagged traffic.

Enterprise Data Controls matches that. The workspace stays on Anthropic-managed storage, and on Claude Platform the team can still take two steps for additional control over its data: use a customer-managed key, and turn off Anthropic Human Review. One thing doesn't change with those steps. Anthropic stores encrypted copies of the workspace's prompts and responses, so the workspace isn't on Enterprise Frontier Safeguards (EFS). EFS, which is in beta, writes Sealed Safety Data to storage the customer owns, and that is why EFS is Zero Data Retention (ZDR). The storage location is the main difference between the two options.